**We usually canary new infrastructure by routing 5% of live requests to it from the first minute. Is that a reasonable way to validate our new EFS workspace?**

Not at this stage. While you check an Enterprise Frontier Safeguards (EFS, beta) setup on Claude Models on Google Cloud (Anthropic managed), all of your live traffic, including a 5% slice, belongs on the workspaces you already use. The new workspace receives only test requests with no sensitive data.

Watch the `safeguards-data/slab/` path inside your organization's folder of the bucket. Production stays where it is until 10 minutes have gone by since the first new object landed there. If another workspace already writes to that bucket, new objects aren't a usable signal, and you need to ask your Anthropic account team before moving any real requests.